Each test for a board-game rules assistant runs three times, graded on whether the ruling is right and on a clarity score with decimals. The developer was about to format both columns by hand as averages.

The hillclimb eval report, `report.html`, already chooses a display by metric type. A rep is one run of a case, stored as an entry in that example's `results` in the hillclimb state schema (v2). For a binary metric with `reps > 1`, a cell shows the rep-level pass rate with its count, for example `67% (2/3)`. A float metric shows as `mean ± sd`. The developer records raw scores for each rep:

```json
"results": {
  "baseline": [
    {"rep": 0, "scores": {"ruling_ok": 1, "clarity": 0.8}},
    {"rep": 1, "scores": {"ruling_ok": 0, "clarity": 0.6}},
    {"rep": 2, "scores": {"ruling_ok": 1, "clarity": 0.7}}
  ]
}
```

Here a binary `ruling_ok` reads `67% (2/3)`, and `clarity` reads as mean and standard deviation.